A farm-equipment rental service has a table of which models may guide its Claude Haiku 5.5 booking agent. Now a Claude Opus 4.6 agent and a Claude Sonnet 4.6 agent are joining, and the developer would like to extend the table rather than retype it.

The table serves the advisor tool, a Messages API beta in which an executor model gets guidance from an advisor model. The lists nest. Claude Sonnet 5 and Haiku 5.5 executors share fifteen advisors: Mythos and Fable 5.2, 5.1 and 5, Opus 5.6, 5.5, 5, 4.8 and 4.7, Sonnet 5.6, 5.5 and 5, and Haiku 5.5. A Claude Opus 4.6 executor accepts all fifteen, `claude-haiku-5-5` and `claude-sonnet-5` included, and adds `claude-opus-4-6`. A Claude Sonnet 4.6 executor accepts those sixteen and adds `claude-sonnet-4-6`. A pair outside an executor's list returns a `400 invalid_request_error`.